Someone who owns a domain and wants it to lead to a page they already have, for example a Google Doc or a booking page, can arrange that from a conversation with Claude. The setup takes a single DNS change and gives the domain secure https. The Claude marketplace lists the plugin that does this under the name Domain for Anything by WeInc.